iHatePosting, a social media automation plugin in the Claude marketplace, works across 15 platforms according to its listing. They are X, LinkedIn, Instagram, Facebook, Threads, YouTube, TikTok, Pinterest, Bluesky, Mastodon, Google Business, Discord, Slack, Telegram, and Tumblr. LinkedIn is counted once among the 15, and its coverage includes both profiles and pages.